**SEP-2484: three conditions for `Final`**

SEP-2484 (created 2026-03-27) sets three conditions before an in-scope Model Context Protocol (MCP) Standards Track SEP, meaning a proposal that introduces or modifies observable protocol behavior, can go from `Accepted` to `Final`:

1. A conformance scenario tagged with the SEP number is merged into the conformance repository.
2. A traceability file, which maps normative requirements to checks or exclusions, accompanies that scenario.
3. The scenario passes against the SEP's reference implementation.

All three must hold for the transition.